A `tool_use` block is the structured form in which a model emits a tool call. With thinking disabled, Claude Opus 5 occasionally skips that block and writes the call into its user-facing text. The turn completes normally, yet the call never runs. In agentic loops the leaked text remains in the conversation history, so later turns are affected too. Tool-heavy workloads such as search see this most often.